Priya, a dental hygienist, wants to train before work twice a week and fit in a lunch with colleagues. She has been scrolling through her Android calendar for gaps and entering each session by hand.

Claude on Android can read and manage her calendar on any Claude plan. It requests calendar access if she hasn't already granted it. To check availability, Claude reads the calendar and identifies free slots, and it answers questions such as "What meetings do I have tomorrow?" To create an event, Claude prepares the details and adds it to the calendar. Recurring events work too: "Create a recurring workout session every Tuesday and Thursday at 6 AM."

Priya can edit or delete events as needed, with one condition. The ability to edit an event depends on her ownership of it, which matters for an event such as a staff meeting that someone else owns.